**Connectors in Claude Cowork**

Connectors let Claude Cowork work directly with a user's systems, such as GitHub, Slack or Linear. They are set up in Cowork under Customize → Connectors. The user controls permissions and access for these tools. A manager drafting engineering performance reviews, for instance, connects GitHub there so that Cowork can pull each report's merged PRs for the period.